**Q: Someone told me that with Bedrock, the Anthropic Python SDK puts the beta flags in the request body. Is that really what happens?**

That's right. According to CLAUDE.md, the contributor guide of anthropics/anthropic-sdk-python, Bedrock copies `anthropic-beta` into the body as `anthropic_beta`. Watch the spelling when you search for it: the header name has a hyphen, and the body field has an underscore. The header is the one that SDK methods fill in at the method level, where a method for a beta API adds that API's `anthropic-beta` value by default and joins it with the caller's `betas`. For Bedrock, that header value is also copied into the request body.